With client-side fallback, the beta Claude SDK middleware that retries refusals on other models, the response names the model that answered. In Python that name is in `response.model`. The `fallback` blocks mark the handovers from one model to another. Server-side fallback, where the API does the retry, also names the answering model and marks handovers with these blocks.

```python
from anthropic import Anthropic, BetaRefusalFallbackMiddleware

client = Anthropic(
    middleware=[BetaRefusalFallbackMiddleware([{"model": "claude-opus-4-8"}])],
)
response = client.beta.messages.create(
    model="claude-opus-5-5",
    max_tokens=1024,
    messages=[{"role": "user", "content": "How do I prevent buffer overflows in C?"}],
)
print("Served by", response.model)
```